The pilot phase of Anthropic's Claude Science adoption roadmap has champions, the teams chosen to lead adoption, running real analyses on real lab data with weekly check-ins. They measure three metrics against criteria defined upfront. Cycle time, the most common, compares how long an analysis took before Claude Science with how long it takes after, on the same dataset class. Keep-rate is how often a scientist or PI trusts the result without re-running it by hand. Cold-reproduce rate tracks whether a different scientist can re-run an artifact cold.